Claude Fable changed how Uber's security team prepared context for threat modeling. The team, led by Chief Information Security Officer Philip Martin, started working with Claude on threat modeling before Claude Code existed, and at that time it assembled the context by hand. As of Anthropic's interview with Martin on October 13, 2026, Claude gathered that context itself with Claude Fable, drawing on code, design docs and ticket history.